A QA team's checkout-testing agent used to launch Chromium on the same machine as its TypeScript code. Now the browser is moving to a separate container, and the team fears that its list of allowed sites and its approval prompts must be rebuilt over there.

They can stay put. The browser toolset in the Claude Python and TypeScript SDKs (beta) calls a browser remote when it has no filesystem in common with the process running the SDK. A browser in another container qualifies. So does one reached at a DevTools URL, and one rented from a hosted browser service.

For all three kinds, the URL policy (the check on `navigate` calls), request interception, and the `confirm` approval callback continue to execute in the team's own process. File handling is what needs another look, because the path checks shipped with the SDK don't protect a remote browser.